**Code data that survives retention cleanup in Claude Desktop on 3P**

Prompt history and shell snapshots stay on a device even after old Code sessions are cleared. So does any session that is running or showing on screen, and any session under a different computer login or organization ID. Sessions over SSH or in WSL also remain until an administrator adds them with `codeSessionRetentionIncludeSshAndWsl`. These are examples of the exceptions to the idle-day deletion that Claude Desktop on 3P performs in third-party mode under the `codeSessionRetentionDays` key, introduced in version 1.52386.0.